**Q: Max number of `cache: true` blocks in one `$.model.complete` call? What happens if I go over?**

Four. In a Claude Code mod, adding `cache: true` to a `{ text }` block in `prompt` or `system` sets a cache breakpoint, a point up to which the Claude API caches the start of the request. The API accepts up to four breakpoints per request.

One more comes back as an `api-error` in `r.reason`, where `r` is the result of the call. A Claude API failure doesn't reject `$.model.complete`, so don't wait for an exception: check `r.isAnswered`, and read `r.reason` when it's `false`. The block-array form that carries `cache: true` requires Claude Code v2.1.292 or later.